For a known bug to be credited to `/code-review` in a Claude Code eval, more than half of the reviews of its pull request must rate it at the severity important. The tally is made in findings, one per bug, so a pull request with several bugs contributes several findings. A line such as "3 of 4 findings caught" expresses the outcome. The public beta `/eval-builder` command labels this score Recall.